**A webhook arrived, yet the EFS status looks the same**

An unchanged status after a notification is possible behavior in Enterprise Frontier Safeguards (EFS) on Claude Platform. A platform may retrieve the customer's user profile, compare `programs.efs` (C# and Go: `Programs.Efs`) with its stored copy, and find no visible difference. The notification means "might have changed," nothing stronger. Anthropic sends it, for example, on approval, on withdrawal of approval, when a feature turns `inactive`, or once the platform ends EFS for that customer. The webhook event in all of these cases is `user_profile.program_status_updated`.